Reasoning from Claude Opus 5.6 or Claude Sonnet 5.6 does not survive one particular mid-conversation model switch on the Claude API, although reasoning from most models does. The destination models with this rule also preserve each other's reasoning when a conversation moves from one to the other. They are Claude Fable 5.2 and Claude Mythos 5.2.